Setting `tool_choice` to `none` does not by itself remove the tool overhead from a Claude API request. On Claude Haiku 4.5, for instance, `none` with a tool supplied still carries 496 tokens, and the number drops to 0 only if the request has no `tools`. That 496 is the model's tool use system prompt count, which presumes at least one tool. It measures only the automatically included prompt, so tool definitions, `tool_use` blocks and `tool_result` blocks come on top of it.